**We have a Managed Agents deployment on a schedule. If I pull up one of its runs through the Claude API, is there anything that shows the schedule kicked it off and for what time?**

The `trigger_context` field is where that appears. In the example response from the beta Get Deployment Run endpoint (`GET /v1/deployment_runs/{deployment_run_id}`), which returns the record of a single deployment execution, `trigger_context` is an object whose `type` is `"schedule"` and which carries a `scheduled_at` timestamp:

```json
{
  "scheduled_at": "2019-12-27T18:11:19.117Z",
  "type": "schedule"
}
```

Note that `scheduled_at` lives inside `trigger_context`. The run also has its own top-level `created_at` field, which is separate even though the example uses the same timestamp for both.